`web_fetch` and `web_search` are tools in the Claude Managed Agents agent toolset, and each can be disabled by name when the agent is defined. The toolset entry has the type `agent_toolset_20260401`. Its `configs` array lists the two tools with `enabled: false`, and its `default_config` sets a permission policy of type `"auto"`.

```ts
// TypeScript SDK
const agent = await client.beta.agents.create({
  name: "Coding Assistant",
  model: "claude-opus-5-6",
  system: "You are a helpful coding agent.",
  tools: [
    {
      type: "agent_toolset_20260401",
      default_config: { permission_policy: { type: "auto" } },
      configs: [
        { name: "web_fetch", enabled: false },
        { name: "web_search", enabled: false },
      ],
    },
  ],
});
```